**Stating the action instead of the legal theory**

"Route to GC before term date" tells a ticket reader what to do, whereas "retaliation risk" reveals the legal theory behind the request. Swapping the second phrase for the first is the example given for a drafting rule: any condition whose wording would leak legal theory into the non-privileged tracker comment gets rewritten as an action. Claude is given that rule by launch-review, a skill of the product-legal plugin in Anthropic's claude-for-legal repository.